An adviser at an RIA follows a few dozen companies for his clients, and the set changes every quarter. He asks whether a research plugin for Claude has anything for keeping a running list of stocks.

Pinegap, an AI-powered equity research platform available as a plugin in the Claude marketplace, has three watchlist tools among the 18 tools on its listing. They are watchlist-create, watchlist-list and watchlist-update. All three share the prefix watchlist-, which makes them easy to spot at the end of the alphabetical tool list. RIAs are one of the firm types that Pinegap's listing names, along with hedge funds and mutual funds, and the listing counts "ongoing maintenance research" among the workflows it helps power. To get the three tools, the adviser would use the "Add to Claude" link at claude.com/marketplace/plugins/pinegap.